**Should my code retry on `invalid_scope`?**

*I always treat scope errors as permanent misconfiguration. Does that hold for pushed authorization requests to `auth.claude.com`?*

Not always. With Claude Platform OAuth and Linked billing, both in beta, `invalid_scope` can mean that the request asks for a scope the app doesn't have, such as `offline_access` while **Offline access** is off on the **Permissions** tab. That needs a settings fix or a different request.

The same error also comes back in the few minutes after you change the app's scopes, before the change reaches `auth.claude.com`. In that case, wait and send the request again. If your app still uses the deprecated `org:billing_attribution` scope, sending it with `billing:attribution` or `offline_access` gets `invalid_scope` too.